**Thread helper in the Claude SDK: token handling and resume options**

The thread helper, the Claude SDK's helper for message threads, takes care of the Resumable Messages token: it sends the token itself, so your code doesn't pass it. Resuming a paused turn on the helper takes one of two actions. You can create a new tool runner on the thread, or you can send a request that contains no messages. Resumable Messages is a beta feature with the header `resumption-2026-10-08`.